**Q: My sandboxed client got a 400 with `X-Proxy-Error: ambiguous-request-target`. I've never seen this. What does srt mean by ambiguous?**

The Anthropic Sandbox Runtime (srt) calls a request target ambiguous when it names a different path once normalised than as the client spelled it. Normalising means resolving dot segments and `%2e`, reading `\` in the path as `/`, and collapsing a run of leading slashes to one. Upstream servers differ in how they read such spellings, so a policy that judged one reading can be got around through another.

The setting `network.ambiguousRequestTarget` decides what happens to these requests. Its default, `"refuse"`, produces what you saw: a 400 with that header, sent before the `filterRequest` callback is asked. Nothing is forwarded, and the refusal is recorded as a violation.